Naming and tagging counterparties is the user's job, so two of the three columns start out empty: Contact Name and Contact Tag. The third, Contact Address, is prefilled with the address identifier exactly as it was cased. The largest total fiat volume comes first, and the row sequence lines up with the "Address details" tab. This describes the "Contacts" sheet that the TRES Finance plugin for Claude Code generates with its tres-export-3rd-party-contacts skill.